Before committing a sprint, an engineering manager at a podcast network needs to know how much of a speech-to-text project Claude's Zoom plugin has reference material for. The team has single episodes, a back catalogue and an idea for a microphone demo.

The plugin's `scribe` skill, a background reference for Zoom AI Services Scribe, covers five areas:

- synchronous single-file transcription
- asynchronous batch jobs
- browser microphone pseudo-streaming via repeated short file uploads
- webhook-driven batch status updates
- Build-platform JWT (JSON Web Token) generation and credential handling

The skill also lists trigger phrases in its frontmatter, among them:

```yaml
triggers:
  - "zoom scribe"
  - "transcribe audio file"
  - "transcribe video file"
  - "batch transcription"
  - "fast mode transcription"
  - "build platform jwt"
```

Single episodes, the back catalogue and the microphone demo each match one of the covered areas.